The local Microsoft 365 connector in Claude Desktop on third-party (3P) needs these hosts allowed on the perimeter firewall once it is configured: `login.microsoftonline.com`, `graph.microsoft.com`, your tenant's SharePoint and OneDrive hosts, and `*.svc.ms`. Allow them even if the **Egress** list, the allowlist that the in-app configuration window computes, doesn't show them. The GCC High and DoD hosts are listed separately, in the network hosts step of setting up the local connector.